Which path should a self-hosted Claude Managed Agents server on Docker Compose be given for a key file? It needs the path inside the container, whether you supply it through a variable in `.env` or through the setting that names the file. For a file `gcp-key.json` stored next to `docker-compose.yml`, this mount line makes that path `/etc/cma-server/gcp-key.json`:

```yaml
- ./gcp-key.json:/etc/cma-server/gcp-key.json:ro
```

The line goes in the `x-server-mounts` list, and `docker compose up -d` applies it. Because each upgrade ships a replacement `docker-compose.yml`, restore the line there before starting the new stack.